Someone on a museum's digital team added a build check that rejects any Claude model name containing `opus-4`, on the theory that those versions must be obsolete. Now the exhibit-guide generator, which runs Claude Opus 4.8, fails every build.

The check is too blunt. Three Claude Opus 4-series models remain among the current, recommended Claude models, all with the status Active: Claude Opus 4.8 (`claude-opus-4-8`), Claude Opus 4.7 (`claude-opus-4-7`) and Claude Opus 4.6 (`claude-opus-4-6`). Each has a 1M-token context window and a 128K-token max output, matching the Opus 5-series limits.

A better check asks the Models API about the exact alias and reads `max_input_tokens` (context window) and `max_tokens` (max output) from the JSON reply:

```bash
curl https://api.anthropic.com/v1/models/claude-opus-4-8 \
  -H "x-api-key: $ANTHROPIC_API_KEY" \
  -H "anthropic-version: 2026-10-21"
```

For Claude Opus 4.8 those fields read `1000000` and `128000`.